**`actor.name`**

`actor.name` is the user's full name in `GET /v1/organizations/analytics/user_cost_report`, the legacy per-user cost report for Claude Enterprise. It reads `"Deleted User"` when the account itself is deleted, or when the user is no longer a member and the organization has chosen to hide removed users' names. Otherwise removed users keep their name, unless `email_address` is withheld, which makes the name null too. A user who never set a name has null. System-minted service accounts show the service name, such as `"Claude Security"`, or null.